A freelance web developer on the Pro plan leaves her Claude Code session open over a long lunch. Coming back, she wonders how much her next message will send from scratch, which models her usage went to, and what changed in an earlier update.

Claude Code 2.1.92 addressed all three questions. Pro users who return to a session after the prompt cache has expired now see a hint in the footer showing roughly how many tokens the next turn will send uncached. For subscription users, the `/cost` command gained a breakdown per model and by cache hits. And `/release-notes` became an interactive version picker, so she can choose the version she wants to read about.

She checks the footer before typing, runs `/cost` for the breakdown, and opens `/release-notes` to pick a version.